**Decision guide: connector or export in Claude for Manufacturing?**

Claude for Manufacturing, a plugin for Claude, works from the systems a company already runs. Anthropic describes two routes by which a system's information reaches Claude, and the choice depends on whether the plugin has a connector, meaning a link to that particular system.

| Your system | Route |
|---|---|
| Autodesk Fusion | Connector |
| Infor | Connector |
| Microsoft 365 | Connector |
| Oracle NetSuite | Connector |
| A system with no connector | Save regular exports to Microsoft 365, and Claude works from the files |

Microsoft 365 has two roles here. It is one of the four connectors, and it is also the place where exports from unconnected systems are saved.

Anthropic's example of the plugin at work is an estimator who can have Claude read a customer's request, compare costs on similar jobs, and draft the quote. Suppose a company wants that workflow but keeps its past job costs in software that is not among the four connected products. Under Anthropic's guidance, the company would export from that software regularly and save the files to Microsoft 365 for Claude to use.

Whichever route applies, Anthropic gives one way to begin: install the Claude for Manufacturing plugin, then tell Claude, “Set us up.”